# Checklist: moving a seat-based Claude Enterprise plan to the single Enterprise seat

This checklist is for Claude Enterprise organizations on the legacy Standard and Premium seats.

**1. Know when the move happens.** The plan transitions to the usage-based model with the single Enterprise seat at its next contract renewal. To migrate before the renewal date, contact your Anthropic Contact or Anthropic's Sales team.

**2. Understand the billing you are leaving.** Each Standard or Premium seat costs a flat monthly fee, and usage limits are included in that fee. For the exact figures on your seat-based plan, the Anthropic Contact or the Sales team is the place to ask.

**3. Check whether usage credits are on.** Usage credits are an option that Owners can enable on seat-based plans so that team members can continue working once they hit their seat's usage limits.

**4. Review every spend limit before the move.** Open **Organization settings > Usage** and look at all three levels:

- organization spend limits
- group spend limits
- individual spend limits

After the move to the single Enterprise seat, these limits count all usage, not just usage credits. A limit that was sized for usage credits alone can therefore be too low and quickly block your users.

**5. Read the migration guide.** The Claude Enterprise seat type migration guide in the Claude Help Center has more on the change.